Importing `AnthropicAWS` from the `anthropic` Python package gives a client (in beta) for Claude Platform on AWS. Called with no arguments, it takes its region from `AWS_REGION` and its workspace from `ANTHROPIC_AWS_WORKSPACE_ID`.

```python
from anthropic import AnthropicAWS

client = AnthropicAWS()

message = client.messages.create(
    model="claude-opus-5-6",
    max_tokens=1024,
    messages=[{"role": "user", "content": "Hello!"}],
)
print(message)
```

An organization with a Zero Data Retention (ZDR) arrangement should check that the arrangement applies to Claude Opus 5.6 before calling that model.